Turns above 64,000 tokens were scarce even when agents were allowed 128,000 per turn. Seven appeared among 17,750 turns from Claude Fable 5.2, and two among 14,331 from Claude Fable 5.1. Claude Opus 5.5 had none, topping out near 61,000 tokens. Anthropic gathered these turn lengths in its internal repository-task benchmark for measuring output caps.